**Keeping the system prompt out of guardrail tags**

For its prompt attacks filter, Amazon Bedrock advises tagging user input and leaving the system prompt outside the tags. This matters for the Claude apps gateway, because a guardrail filter can flag the system prompt that Claude Code itself sends and block the request. The setting that exposes it is the `all_messages_and_system` value of `input_tagging`; the other three values leave the system prompt untagged. Gateway servers accept `input_tagging` starting with Claude Code v2.1.316.